Daily renewal applies to Claude Enterprise MCP tunnel installs that use a setup token or your own certificate authority (CA). Once 30 days or less remain on the server certificate, it signs a replacement with the install's CA. No token or API call is involved, and that install's proxy doesn't need a restart. It never looks at the CA's expiry date, so check that date yourself on the tunnel's page in claude.ai.